**Questions and answers: how Canopy represents people**

*What is Canopy?* It is a JIRA-like project management app specified in `prompts/canopy/BUILD_PLAN.md`, part of Anthropic's archived riv2025-long-horizon-coding-agent-demo repository.

*How does the plan model a team?* It describes a multi-user simulation. Several users can be created locally, and switching among them imitates a team. Issues can be assigned to any of them and filtered by assignee. The plan adds a caveat: all users share the same browser storage.

*How do users appear on screen?* They appear as circular avatars in three sizes, 24px, 32px and 40px, showing uppercase initials. Avatars that overlap in a group are outlined with a 2px white border. Priority, status and labels are shown with badges, which are 20px-high pills in 11px text; a label badge takes its background from the label color at 15% opacity.

*What does the app fill in or remember for a user?* The plan's "smart features" set an issue's reporter to the current user and build its key from the project key and a counter. The create modal focuses the summary field and remembers the project used last. View preferences for sort, filter and group are also remembered.

*What does the plan require for people with accessibility needs?* Text contrast must reach 4.5:1, the WCAG AA minimum. All interactive elements show a visible 2px focus ring, all controls have ARIA labels for screen readers, and the full app works by keyboard. Canopy must also respect `prefers-reduced-motion` and keep working with fonts scaled up to 200% zoom.